Desktop, headless server, Wayland and X11 over SSH are the four ways the video-sdk/linux skill of the partner-built Zoom plugin runs the Zoom Video SDK Qt quickstart (videosdk-linux-qt-quickstart). Building it first requires the packages `qt6-base-dev`, `qt6-tools-dev`, `libasound2-dev` and `cmake`, with `Qt6_DIR=/usr/lib/x86_64-linux-gnu/cmake/Qt6` exported. The headless and Wayland cases differ in the `QT_QPA_PLATFORM` variable, and every case ends in the script `./run_qt_demo.sh`.

```bash
# Desktop
./run_qt_demo.sh

# Headless/Server
QT_QPA_PLATFORM=offscreen ./run_qt_demo.sh

# Wayland
QT_QPA_PLATFORM=wayland ./run_qt_demo.sh

# X11 with SSH forwarding
ssh -X user@host
export DISPLAY=:10.0
./run_qt_demo.sh
```